When a Claude Code user mentions Codacy or asks about code quality metrics, the Codacy plugin has a skill whose description says to use it in those cases. That skill retrieves information from Codacy Cloud about repositories, issues, security findings, pull requests, tools, and patterns, working through the Codacy Cloud CLI. Its name is `codacy-cloud-cli`.